Which SDK class serves wrapped Model Context Protocol (MCP) tools from a Claude Managed Agents (beta) self-hosted sandbox? It is one found only in the Python, TypeScript and Go SDKs. It takes the converted MCP tools together with the built-in toolset, obtained from `agenttoolset.BetaAgentToolset20260401()` in Go, `betaAgentToolset20260401()` in TypeScript, or `beta_agent_toolset_20260401()` in Python. That class is `EnvironmentWorker`, and the other Anthropic SDKs do not include it.